One-inch margins in the `docx` library are written as 1440 on each side, because measurements are in DXA (1440 = 1 inch). Landscape pages use `PageOrientation.LANDSCAPE`, and page numbers can be formatted as "decimal", "upperRoman", "lowerRoman", "upperLetter" or "lowerLetter" through `formatType`. The DOCX Library Tutorial in Anthropic's resume-generator demo (claude-agent-sdk-demos) places all of these settings in a document section's `properties.page` object:

```javascript
const doc = new Document({
  sections: [{
    properties: {
      page: {
        margin: { top: 1440, right: 1440, bottom: 1440, left: 1440 },
        size: { orientation: PageOrientation.LANDSCAPE },
        pageNumbers: { start: 1, formatType: "decimal" }
      }
    },
    children: [/* content */]
  }]
});
```